**Q: I learned the Claude Files API when it needed the `files-api-2025-04-14` beta header. I'm starting a new TypeScript project. I still have to send that, right?**

You don't. The Files API has left beta, so TypeScript code calls it through `client.files` and sends no beta header at all. For example, uploads go through `client.files.upload`.

Check your SDK version first: this usage requires `@anthropic-ai/sdk` 0.119.0 or later. Older projects that still send `files-api-2025-04-14` can be migrated off the header. One behavior to know during that move concerns `expires_at`, the file's expiry time. Without the header it is `null` for files that have no expiry, while requests carrying the header receive it only when an expiry is set.